**More to operate, fewer built-in features**

With a cloud environment in Claude Managed Agents (beta), you operate nothing. One alternative reverses that: the hosts that carry out tool calls become yours to run, and several conveniences disappear. Runtimes and packages no longer come preinstalled. Vaults' environment variable credentials stop working, as does repository skill discovery. The `file` and `github_repository` session resources are gone as well. You accept these terms by choosing a self-hosted sandbox, an option meant only for cases where tools must run on infrastructure you control.